A purchasing lead at a furniture factory is pleased: the connector an engineer found for their inventory system is listed as free. She wants to know whether anything could still end up costing money or effort.

Two checks in the Claude for Manufacturing plugin address this. Its access ladder treats a community MCP server, a connector written outside the vendor, as Tier 2 and requires an evaluation before use. The licence check covers the licence and also what the server depends on, because a free MCP that needs a paid commercial driver, such as a JDBC licence or a vendor SDK, is not free.

The other check records the publisher, the maintainer and when the server last changed. The reason given is that "a stale community server is a fork you will own," meaning the integrator ends up maintaining it. Anything the listing omits is marked *not found*.